Devon administers an internal agent service and wants an inventory screen: which plugins a session has loaded, where each is installed, and which version it claims to be.

The TypeScript Agent SDK supplies this in the `plugins` field of the `reloadPlugins()` response. Each entry is a loaded plugin with its `name` and its install `path`.

```typescript
const result = await q.reloadPlugins(); // q is the Query from query()
for (const plugin of result.plugins) {
  console.log(plugin.name, plugin.path);
}
```

The optional `version` needs two precautions. It repeats what the plugin's manifest declares and is omitted when the manifest declares none, so Devon's screen must handle a missing value. It is also controlled by the plugin's author, so he should validate it before trusting it.